**First time wiring this up: who holds on to the shell between messages, and can Claude watch a command as it runs?**

Your application holds it, and Claude cannot watch. Session state for the Claude bash tool lives on the client side, so your code keeps one bash process alive across turns. That process is what preserves the working directory and environment variables:

```python
commands = [
    "cd /tmp",
    "echo 'Hello' > test.txt",
    "cat test.txt",  # The session is still in /tmp
]
```

The third command finds the file because all three ran in the same session.

Output is not streamed. Claude asks for a command in a `tool_use` block and learns what it printed only when your application returns the `tool_result` block in the next request.